**Limiting an SDK agent by spend**

Production agents built with the Claude Agent SDK should, as a good default, have a budget, since a loop with no limits keeps running until Claude finishes on its own. The SDK can cap the loop's turns (its passes of output and tool execution) according to a spend threshold instead of a fixed count. In the Python and TypeScript SDKs, that option is `max_budget_usd` / `maxBudgetUsd`.